The New Relic connector for Claude supports both analysis and reporting on New Relic data. Its marketplace listing names five things Claude can analyze with it: errors, logs, transactions, golden metrics and deployment impact. The listing also names two kinds of report it can generate, alert insight reports and user impact reports. These sit beside the connector's querying, lookup and alert review features.